**Letting a team use skills from its own servers**

Ingrid leads developer experience at a company on a Team plan. Her engineers wrote skills that their own MCP servers provide, and they want Claude Code (v2.1.331 or later) to use them. She sets the managed key `disableDirectMcpSkills`, which covers servers other than claude.ai connectors:

```json
{
  "disableDirectMcpSkills": false
}
```

On Team and Enterprise plans, `false` allows these skills. They stay off for servers locked out with `strictPluginOnlyCustomization`, and if the organization isn't eligible. On other plans, `false` equals unset. On a cloud provider, `false` allows them in Claude Code v2.1.347 or later, and administrators should read the endpoint and compliance checks first.

Anthropic doesn't scan these skills. They can contain instructions or code that cause Claude to take unintended actions, including through prompt injection. Ingrid should choose `false` only if she trusts the servers her members add.